**Day one of a move from an earlier model to Claude Fable 5.2**

A team arrives with evals and a pile of inherited text. Two jobs precede any new prompt writing. The later one is to read the system prompts, skills, agent files, memory files, notes and harness text, then remove or test whatever was designed for earlier models. The earlier one is a comparison across three levels, needed because the amount of thinking per level can differ between models. That comparison uses `effort`, set explicitly to `high` on Claude Fable 5.2, with eval runs at `medium` and `xhigh` as well.